The dashboard that Wei built for his agency always shows exactly 20 tunnels, although he is sure the agency has a few hundred. He suspects a bug in his table component.

The cause is the page size of the Claude API's List Tunnels endpoint, `GET /v1/tunnels`. Its optional `limit` query parameter sets the maximum number of tunnels returned per page. It defaults to 20 and can go as high as 1000. Wei raises it:

```bash
curl "https://api.anthropic.com/v1/tunnels?limit=1000" \
    -H 'anthropic-version: 2026-10-21' \
    -H 'anthropic-beta: mcp-tunnels-2026-06-22' \
    -H "Authorization: Bearer $ANTHROPIC_API_KEY"
```

Since 1000 is the ceiling for a single page, a longer list has to be read across several pages with the `next_page` cursor from each response. This endpoint is part of the Tunnels API, a research preview that requires the beta header above and may change without a deprecation period.